**One lookup for a product that calls several Claude models**

Picture an application that sends some requests to Claude Haiku 5.5, others to Claude Sonnet 5.6, and the rest to Claude Opus 5.5. Its maintainers want each model's lifecycle status and the retirement commitment attached to it. They don't need to collect this model by model, because a single Claude Platform page covers all Claude models at once. That page is called Model deprecations, and it can be read at https://platform.claude.com/docs/en/about-claude/model-deprecations.